**Q: I maintain a Claude Code plugin with several skills. They share a script, and they also build a cache I don't want to lose on every release. Where should each go?**

Two variables cover these cases, and Claude Code substitutes both only in plugin skills.

`${CLAUDE_PLUGIN_ROOT}` is the plugin's installation directory. Use it for scripts or files bundled anywhere in the plugin, including resources that several of its skills share, such as `${CLAUDE_PLUGIN_ROOT}/scripts/common.sh`.

`${CLAUDE_PLUGIN_DATA}` is the plugin's persistent data directory, which survives plugin updates. Installed dependencies, generated files, and caches that must outlive an update belong there, so that's the place for your cache.

In a personal or project skill outside a plugin, neither variable is replaced.